Largest, medium and small are the labels used to rank a proposed Claude API latency change when real figures can't be obtained. They take the place of numbers, so nothing unverified is presented as a figure. The preferred route is to fetch the live documentation first and confirm whether the option is available, which parameters it takes, what limits apply and what it costs. The `/claude-api latency-optimize` workflow follows this practice for each latency lever before stating such facts.